Returning from a meeting, Sofia finds that her Claude Code session ended with the line "All tests pass." She wasn't watching, so she reruns the entire suite to be sure, which takes most of her coffee break.

That sentence alone tells her very little. The better habit is to ask Claude for evidence: the command it ran together with the output, or the screenshot if the check was visual. Reading that output is quicker than repeating the check herself, and for a session nobody watched, it is the only evidence there is.

Sofia can add the request to her prompt, for instance `show me the test command you ran and its output`. The advice holds for every kind of check in Claude Code, whether it was stated in a prompt, set with `/goal`, enforced by a `Stop` hook, or done through `/code-review`.